Retry loops have piled up in a greenhouse control app. Whenever a call to its custom irrigation tool doesn't match the definition, hand-written code discards it and asks again. The developer would prefer calls that match in the first place.

The Claude API offers strict tool use for this. Adding one property to the tool's entry in the `tools` array makes tool names and inputs follow the tool definitions:

```json
"strict": true
```

`strict` is available on all tools except four: `mcp_toolset` (the MCP connector), `computer_toolset_20260801`, `browser_toolset_20260801` and the wait tool, `wait_20261101`. The two toolsets reject `strict: true` with an `invalid_request_error`, and the wait tool produces a 400 error. Because the irrigation tool is user-defined, one more rule matters: with `strict: true`, it can't list a code execution caller in `allowed_callers`.